On December 11, 2026, Tomás, an office manager at a veterinary clinic, is deciding whether to recommend an autonomous work assistant to his team. He has read about it but would rather watch it operate before he makes the case to the clinic's owners.

Anthropic offered exactly that for Claude Duet, its proactive agent that checks connected tools and picks up tasks without being asked. In the December 10, 2026 announcement that took Claude Duet out of research preview, Anthropic scheduled a live webinar to show the product in action, with the team that built it. The session was set for Thursday, December 17 at 11 AM PT, and the announcement invited people to register for it. For written guidance on getting started, Anthropic pointed readers to its help center.